**We have a Claude Console organization and build on Claude Platform. Can we call the endpoint that returns a plugin's version details?**

No. The Plugins API, which includes the Get Plugin Version endpoint (`GET /v1/organizations/plugins/{plugin_id}/versions/{version}`), is available to Claude Enterprise organizations only. Claude Platform organizations, also called Claude Console organizations, do not have access to it.

A second exclusion is worth checking even if your company also has a Claude Enterprise organization: the Plugins API is not available to organizations with HIPAA readiness enabled. To retrieve a Plugin's version through this endpoint, the organization therefore has to be a Claude Enterprise organization that does not have HIPAA readiness turned on.